A new security mechanism, architecture, training technique or hardware/software interface improves the computer itself, which weighs in favor of a software or AI invention on US § 101 eligibility. Describing specific technical means rather than mere results helps too, as does advancing a technical field (compression, cryptography, robotics, image processing) when the disclosure spells out the means. These are the ✓ green flags of Screen 3 in `/ip-legal:invention-intake`, a skill of the ip-legal plugin in Anthropic's claude-for-legal repository.